**Q: Need an inventory of our Managed Agents: ID, name, model, one line each. One-liner with `ant`?**

```sh
ant beta:agents list --transform '{id,name,model}' --format jsonl
```

Two flags of the `ant` CLI (Anthropic's command-line client for the Claude API) do the work. `--transform` takes a GJSON path, and `{id,name,model}` is an object projection: it builds a smaller object holding only those three fields. On a list endpoint the projection is applied to every item, unless you choose `--format raw`. `--format jsonl` then prints JSON Lines, one object per line, which is the form to read lists in from scripts. Agents are a beta resource, which is why the command starts with `beta:`; the CLI sends the matching `anthropic-beta` header for you.